# Lab sheet: predict the output of a TypeScript call to Claude

**Aim.** Send one message to the Claude API with the Anthropic TypeScript SDK and explain what appears in the terminal. You need a sign-in from `ant auth login` or an `ANTHROPIC_API_KEY` environment variable.

**Setup.** The npm package is `@anthropic-ai/sdk`.

```bash
mkdir claude-quickstart && cd claude-quickstart
npm init -y
npm pkg set type=module
npm install @anthropic-ai/sdk
```

**Program.** Save this as `quickstart.ts` and execute it with `npx tsx quickstart.ts`.

```typescript
import Anthropic from "@anthropic-ai/sdk";

const client = new Anthropic();

const message = await client.messages.create({
  model: "claude-opus-5-6",
  max_tokens: 1000,
  messages: [{ role: "user", content: "Suggest a warm-up routine for a beginner cyclist." }]
});

for (const block of message.content) {
  if (block.type === "text") {
    console.log(block.text);
  }
}
```

**Question 1. Does the terminal show a JSON object or prose?** It shows Claude's answer as text. The program logs `block.text` and nothing else from the stored `message`.

**Question 2. Why is there a loop?** A Messages API reply keeps its content as a collection of blocks instead of a single string. The collection is `message.content` in TypeScript and Python, and `message.Content` in C# and Go.

**Question 3. What does the `if` contribute?** It confirms that a block is a text block before its text is read.

**Question 4. Would the model line be the same in another SDK?** Python uses the identical string, `"claude-opus-5-6"`. The C# starter writes `Model.ClaudeOpus5_6` and the Go starter writes `anthropic.ModelClaudeOpus5_6`. A max-tokens value of 1000 is common to all four.